Anneke maintains the config file for a newsroom's fact-sheet generator. Editors assign a main Claude model and a backup for declined requests, and she wants an allowlist that rejects names outside what the platform supports.

Retrying a refused request (one that returns `stop_reason: "refusal"`) on another model is supported for twelve Claude models:

- Haiku: `claude-haiku-5-5`
- Sonnet: `claude-sonnet-5-5`, `claude-sonnet-5-6`
- Opus: `claude-opus-5`, `claude-opus-5-5`, `claude-opus-5-6`
- Fable: `claude-fable-5`, `claude-fable-5-1`, `claude-fable-5-2`
- Mythos: `claude-mythos-5`, `claude-mythos-5-1`, `claude-mythos-5-2`

Those twelve IDs become her allowlist. The backup model still validates each retried request as usual, so the settings must fit it. Claude Haiku 5.5 has no server-side fallback, so any desk that uses `claude-haiku-5-5` relies on the newsroom's own retry code.